**Newbie question: we replaced a prototype agent in Claude Managed Agents. How is it shelved from Ruby, and what comes back from the call?**

The operation is called archiving, and it needs only the agent's ID. Pass that ID to `client.beta.agents.archive`, which sits in the same `client.beta.agents` namespace as `create` and `update`. The call returns an object whose `archived_at` field records when the agent was archived.

```ruby
archived = client.beta.agents.archive(agent.id)
puts "Archived at: #{archived.archived_at.iso8601}"
```

In this snippet, `agent.id` is the ID that `client.beta.agents.create` returned for the prototype. `iso8601` turns the archiving time into a string that you can print or log.